**Style notes in the anthropic-sdk-typescript CLAUDE.md**

The style notes in the CLAUDE.md of anthropics/anthropic-sdk-typescript hold three naming rules. First, "middleware" is not pluralized: a list of them is still `middleware`, as in the client's `middleware` option and `applyMiddleware`, and never `middlewares`. Second, names use API terms such as `tool`, `input_schema` and `run`. Third, a factory for a versioned tool gets a date suffix, as in `betaAgentToolset20260401`.